**Q: My eval prints a pass rate for each model. What else should the report show before I pick one?**

The audit checklist (`audit.md`) in the eval-audit-and-sweep skill, from Anthropic's "Picking the Right Model" workshop in the anthropics/cwc-workshops repository, says pass rate alone rarely answers the question a user really has. That question is usually some form of "what is the best quality I can get for a given cost or latency?" The checklist tells Claude to confirm that the report puts pass rate, cost per success and latency side by side for each arm, meaning each configuration being compared, so the tradeoffs are visible. It also has Claude check that every per-trial metric reflects the model under test rather than the test rig around it.